**Continue** and **Log out and continue** are the buttons that clear two sign-up messages on Claude Platform on AWS. Click **Continue** a second time if the first submit shows "Sign-up failed: Failed to enable OutboundWebIdentityFederation", because the IAM enablement can take a moment to take effect. Click **Log out and continue** if following the setup link leads to "Signed in as a different account". The page then reauthenticates you with the email address you entered.